**Q: When I think about the Claude Agent SDK's message buffer, I can just go by an image's file size on disk, right?**

Not safely, because the on-disk size understates what travels through the buffer. The Claude Agent SDK carries images inside messages as base64-encoded data, and that encoding makes them significantly larger. In the Claude Cookbook's Python research agent, a chart of roughly 200KB on disk grows to about 270KB or more once encoded, and the message adds its own overhead on top. This growth is one cause of buffer overflow errors against the default `max_buffer_size` of 1MB (1,048,576 bytes). For agents that analyze images, set a higher limit, such as `ClaudeAgentOptions(max_buffer_size=10 * 1024 * 1024)` for 10MB.